`code_challenge` in a Claude Platform OAuth (beta) pushed authorization request (PAR) is derived from a PKCE `code_verifier` of 43 to 128 characters:

```
code_challenge = BASE64URL(SHA256(code_verifier))
```

The encoded result has no padding. Two other parameters in the same request share a maximum of 2,048 characters. One is `redirect_uri`, which must exactly match a registered redirect URI. The other is `state`, a random value that is used once and checked on the callback.